**Q: Can I cite what `/research-start` gives me straight into a brief? It's part of Claude for Law School Clinics, so I figured the authorities were already checked.**

They are not. The README of Anthropic's Claude for Law School Clinics plugin describes the command's results as "Leads, not authoritative citations" and says students verify everything. Running `/research-start [issue]` on a legal issue produces a research roadmap made up of statutes, case law areas and Westlaw search terms. It shows where to begin looking. The command makes heavy use of the marker `[VERIFY: claim — check source]`, which labels a claim as likely but unverified and which the student must confirm before relying on it.